An existing account, or an account active within the last 30 days: these are the two associations that Claude's sign-up error lists for an email address. Both appear in a single sentence that a person may see when creating a new Claude account after deleting an earlier one. That sentence reads, "The email you used is either associated with an existing account or an account that was active within the last 30 days." The only time period it mentions is 30 days.